**What the `content` field holds, by the timing of a Claude API refusal**

The `content` field of a refused Claude API response (`stop_reason: "refusal"`) depends on the moment the refusal arrived. If it came ahead of any output, `content` is empty and there is nothing to keep. If it came partway through, `content` has the blocks generated up to that point. Those blocks are incomplete and should be discarded. Timing makes no difference to rate limits, which count the refused request either way.